# How to build the rows of a civil element chart with the claim-chart skill

These steps follow civil mode of the claim-chart skill, found in the litigation-legal plugin of Anthropic's claude-for-legal GitHub repository. An element chart pairs each element of a claim or defense with the evidence for it.

1. **Settle the element list.** Claude confirms the list with the user before any mapping. Outside Delaware, New York and California, it asks: "Does your jurisdiction's pattern instruction add / drop / reword any of these?" If the answer is yes, the user's version is used.

2. **Pin-cite the supporting evidence.** A pin cite points to the exact location in a record. The skill's sample formats include:

```
[Doe Dep. 42:15–43:7]
[Smith Decl. ¶ 12]
[DEF00012345 at 3]
[Def.'s Resp. to RFA No. 5]
[Trial Ex. 14 at 2]
[Jones Expert Rep. at 18]
[Pl.'s Resp. to Interrog. No. 8]
```

   Purely legal elements cite a statute or case.

3. **Quote verbatim.** Testimonial and documentary evidence is quoted exactly, with no paraphrase.

4. **Cite what cuts the other way.** Contradicting evidence is the row's vulnerability.

5. **Rate strength** as `strong`, `moderate`, `weak` or `none`. The skill asks for a simple scale because over-calibrated scores are noise, and it says that the `weak` and `none` rows are the ones that matter.

6. **Set the cell state** to `supported`, `partial`, `disputed`, `gap` or `needs-discovery`.

7. **Produce the gap list.** Once mapping is finished, Claude lists the elements with thin or no evidence. The skill calls gap detection "the killer output" and the point of the chart. It also cautions that the list is not a conclusion about the merits and only maps where the case is light.